`${CURL_BODY:-default}` is a form of shell expansion that treats an empty value as unset. The stub `curl` in the claude-agent-sdk-python verify skill uses this form for the body it writes, so an empty `CURL_BODY` yields the default body. The skill lists this as a gotcha and says to test the empty-body branch of `download_cli.py` with a separate stub that runs the following, where `$out` is the file given to `curl` with `-o`:

```bash
: > "$out"
```